**Our organization-wide webhooks are missing since the Claude Security move. Where did they go, and who can fix this?**

They were not copied. When most Claude Enterprise projects moved from the earlier version of Claude Security to the latest version, organization-wide webhooks were left out of the move, according to the Claude changelog entry dated November 23, 2026. They have to be created again in the latest version. The person who does that is an organization owner, and the place to do it is the Webhooks page.